**Managed Agents + GitHub repo: which directory does the code land in, and can I pick it?**

You pick it with `mount_path`. In Claude Managed Agents, a repository is attached to a session as a resource of type `github_repository`, and the `mount_path` key of that resource sets the path at which the repository is mounted for the session. The `url` key says which repository to mount, and `mount_path` says where. This PHP entry puts `https://github.com/org/repo` at `/workspace/repo`:

```php
$resources = [
    [
        'type' => 'github_repository',
        'url' => 'https://github.com/org/repo',
        'mount_path' => '/workspace/repo',
        'authorization_token' => 'ghp_your_github_token',
    ],
];
```

Hand that array to the `resources` argument of `$client->beta->sessions->create`, the beta session call in the Anthropic PHP SDK.